**Making Node.js treat an MCP server project as ES modules**

To have Node.js handle a project's files as ES modules, the project's `package.json` needs `"type": "module"`. In Claude's MCP server quickstart, which builds a JavaScript server that gives Claude a tool to call, the command that adds this setting is `npm pkg set type=module`. It comes right after the command that generates a default `package.json`:

```bash
npm init -y
npm pkg set type=module
```

Both run inside the project folder, made beforehand with `mkdir mcp-quickstart` and entered with `cd mcp-quickstart`.